**Q: So `/debug-zoom` in the Zoom plugin gathers evidence and then just names one root cause, right?**

Not quite. The `/debug-zoom` skill, from the partner-built Zoom plugin for Claude, has a five-step workflow, and after identifying the failing layer and requesting evidence it gives Claude three more instructions. Step three is to produce 2-4 plausible causes ranked by likelihood, so the result is a short ordered list rather than a single verdict. Step four is to route to the most relevant deep references in the plugin's `skills/` directory. Step five is to give a short verification plan so that you, the user, can confirm the fix.